One account can receive opposite verdicts depending on what the agent is told to do. Asked to "check the playbooks", the agent discovers that losing an executive sponsor outweighs good usage numbers and typically marks A-2201 as at risk. Told only to "summarize health", it repeats the metrics like a dashboard and typically calls the account strong. This contrast, in which the system prompt controls the depth of investigation, is shown by the account-intelligence breakout in Anthropic's Agent SDK workshop.